A new team member, Hannah, has been asked to guard a hand-written list in the Anthropic SDK for Python against future API changes. She learns best by copying a working model and wants to know which tests already do this job.

The CLAUDE.md file of the anthropic-sdk-python repository calls them tripwire tests: tests that assert no behaviour and instead compare a hand-written list with the generated type it was derived from. It lists the existing ones:

- `test_message_delta_fields_are_all_accumulated`, in a stable and a beta version
- `test_tracks_tool_input_type_alias_is_up_to_date`, also in a stable and a beta version
- `test_binary_media_types_track_generated_api_types`

Hannah searches the test suite for those names. The second is the one that the guide cites as an example of naming the hand-written code to change in its assertion message or a comment.